# Code review: a wrapper script around `claude -p`

The script under review runs Claude Code non-interactively inside a git worktree that a separate cleanup job sometimes removes and recreates.

```bash
cd "$WORKTREE"
sleep 600
claude -p "Summarize the open changes" 2>/dev/null
echo "done"
```

**Comment 1: the directory can disappear during the wait.** If the cleanup job deletes or moves the worktree after the `cd`, Claude Code can't read its working directory. It exits with code 1 before the session begins, in non-interactive mode just as in interactive mode, and prints `The current directory no longer exists (it was deleted or moved). Start Claude Code from an existing directory.` or `error: The current working directory was deleted, so that command didn't work`. A worktree rebuilt at the same path fails too, since the shell keeps the deleted one until `cd "$PWD"` or a fresh entry.

**Comment 2: stderr is thrown away.** A full disk or an exhausted quota produces a `Claude Code could not save` line on stderr. When the transcript was only partly saved, a later resume may be missing some of the conversation.

**Comment 3: the exit code is ignored, and it isn't sufficient alone.** A failed save yields code 1 for text or `json` output, or when the message names `output sent to a file`. Any other `stream-json` run returns its usual code, so check stderr too.

```bash
sleep 600
cd "$WORKTREE" || exit 1
claude -p "Summarize the open changes" 2>claude.err
status=$?
grep "could not save" claude.err
exit $status
```

**Comment 4: plan the response.** For `the disk is full (ENOSPC)`, free space before the next run on the disk holding the output file or the named path. For `your disk quota is used up (EDQUOT)`, free space or request a larger quota.